**I manage a staging organization and a production organization on Claude Platform, and I'm nervous about running a cleanup script against the wrong one. Can the script find out where it's pointed first?**

It can ask the Admin API. The `/v1/organizations/me` endpoint returns the organization that the calling credential belongs to. With the Anthropic Python SDK:

```python
import anthropic

client = anthropic.Anthropic()

organization = client.organization.retrieve()

print(f"id: {organization.id}")
print(f"name: {organization.name}")
```

The JSON response has three fields, and `type` is `"organization"`:

```json
{
  "id": "12345678-1234-5678-1234-567812345678",
  "type": "organization",
  "name": "Organization Name"
}
```

Have the script compare `organization.id` with the ID you expect and stop on a mismatch. The endpoint applies to both Claude Console and Claude Enterprise organizations.